**Q: My order export shows refunds but no reasons. Will Claude guess why people wanted their money back?**

It is told not to. When analyzing order data, the review-reputation skill in Anthropic's Small Business plugin instructs Claude to "Report what the data shows and nothing beyond it." If refund reasons are not recorded, Claude is to say that they are unavailable and not infer a motive. It can still report the patterns that are recorded, such as repeat refunds against one product or clustered in one date range. What the skill rules out is supplying an explanation for why individual customers asked for refunds when the data holds none.